`use_bedrock`, `use_vertex` and `use_foundry` are inputs of the Claude Code Base Action (`anthropics/claude-code-base-action`) that select a cloud provider with OIDC authentication. They correspond to Amazon Bedrock, Google Vertex AI and Microsoft Foundry, in that order. None of the three is required, and each has the default value `'false'`, so no cloud provider is selected by default.